A community theater keeps its costume inventory as a JSON file on the office server and wants to send it to Claude Platform from a small Go program, under a tidier name than the one on disk.

With the Anthropic Go SDK, open the file, wrap it in the `anthropic.File()` helper, and pass it to `client.Files.Upload()`:

```go
file, err := os.Open("/srv/data/inv_final_v3.json")
if err != nil {
	panic(err)
}
defer file.Close()

fileMetadata, err := client.Files.Upload(context.TODO(), anthropic.FileUploadParams{
	File: anthropic.File(file, "costumes.json", "application/json"),
})
if err != nil {
	panic(err)
}
fmt.Println(fileMetadata.ID)
```

The returned metadata carries the uploaded file's `ID`. Passing the opened file without the wrapper also works, but the SDK then names it after the part of the path following the last `/` (here `inv_final_v3.json`) and sends `application/octet-stream` as its content type.